A secrets manager is the right home for the credential behind a Claude Academy integration, because possession of it is enough to read a Claude Enterprise organization's member email addresses and their records in Anthropic's courses on using Claude. That credential is the Enterprise Admin API key carrying the `read:academy` scope. Anthropic's sample code for listing enrollments picks it up from the environment variable `ANTHROPIC_API_KEY`.